**Designing Claude API auth for a new GKE cluster. What are my federation options, and how do they differ?**

Workload Identity Federation (WIF) gives GKE pods two routes, and they differ in who issues the token.

On the first route, you enable GKE Workload Identity and bind the Kubernetes service account to a Google service account. Pods get Google-signed tokens from the metadata server, with the issuer `https://accounts.google.com`, the same one Cloud Run and Compute Engine use.

The second route leaves out that binding. Pods use a projected `serviceAccountToken` volume and the cluster's own OpenID Connect (OIDC) issuer:

```text
https://container.googleapis.com/v1/projects/PROJECT/locations/REGION/clusters/CLUSTER
```

That issuer is specific to one cluster, whereas the single Google issuer covers every Google Cloud surface. For the second route, follow the WIF with Kubernetes pattern instead of the Google Cloud one.